**Q: Since `agent.md` is recognized by its name, `vault_team.yaml` should work the same way from any folder, right?**

No, vaults are the exception. The Anthropic CLI's `ant apply` (`ant` 2.18.0 or later) recognizes Claude Managed Agents files whose names are or start with `agent`, `environment`, `memory_store` or `deployment`, but a filename never turns a file into a vault, the container that holds credentials.

There are two ways to fix it. Move the file directly into a `vaults/` directory, or leave it where it is and declare the kind with a top-level `type: vault`:

```yaml
# config/vault_team.yaml
type: vault
display_name: Team
```

The file describes the container only, meaning `display_name` and optionally metadata. It never holds a credential.